**The Skill object returned by `POST /v1/skills`**

The Skill object is what the Claude API's Create Skill endpoint returns. It has seven fields: `type`, which is always `"skill"`; `id`; `created_at` and `updated_at`, both ISO 8601 date-time timestamps; `display_name`; `latest_version_id`; and `source`. An example 200 response:

```json
{
  "id": "skill_01JAbcdefghijklmnopqrstuvw",
  "created_at": "2024-10-30T23:58:27.427722Z",
  "display_name": "display_name",
  "latest_version_id": "latest_version_id",
  "source": {
    "type": "custom"
  },
  "type": "skill",
  "updated_at": "2024-10-30T23:58:27.427722Z"
}
```